**Design note: keeping a hobby forum on topic with Claude**

*Need.* A forum for rollercoaster enthusiasts wants posts to stay on its subject. Off-topic material is harmless in general, yet it does not belong on this board.

*Approach.* Alex Albert's Claude Cookbook recipe "Building a moderation filter with Claude" (published March 3, 2024) moderates user-generated text by putting the rules and categories in the prompt itself. One key benefit is that a change of policy means editing the descriptions or examples under "BLOCK" and "ALLOW". The recipe's Python helper `moderate_text(user_text, guidelines)`, which sends a text and a guidelines string to `claude-haiku-5-5` and returns the label, is reused unchanged. Only the string is new:

```python
rollercoaster_guidelines = """BLOCK CATEGORY:
- Content that is not related to rollercoasters, theme parks, or the amusement industry
- Explicit violence, hate speech, or illegal activities
- Spam, advertisements, or self-promotion
ALLOW CATEGORY:
- Discussions about rollercoaster designs, ride experiences, and park reviews
- Sharing news, rumors, or updates about new rollercoaster projects
- Respectful debates about the best rollercoasters, parks, or ride manufacturers
- Some mild profanity or crude language, as long as it is not directed at individuals
"""

classification = moderate_text("Best Places to Buy Cheap Hiking Gear", rollercoaster_guidelines)
```

*Notable rules.* The first BLOCK line enforces the topic. The last ALLOW line tolerates mild profanity on the condition that it is not aimed at individuals.

*Results.* Given five post titles, `claude-haiku-5-5` blocked the two unrelated ones, "Best Places to Buy Cheap Hiking Gear" and "My Thoughts on the Latest Marvel Movie". It allowed "Top 10 Wildest Inversions on Steel Coasters", "My Review of the New RMC Raptor Coaster at Cedar Point" and "Rumor: Is Six Flags Planning a Giga Coaster for 2025?".